**Worked example: a research associate checks two experiments against the literature**

A research associate records experiments in Benchling, an R&D platform, and wants to decide what to run next. The Benchling integration in Claude is meant for this situation: bench scientists and research associates use it to find and summarize data from Benchling or external sources quickly before choosing their next experimental steps.

**Connecting.** Her organization's Benchling tenant already qualifies for the integration. As an individual Claude user, she opens Settings > Connectors, clicks "Connect", and follows the instructions to authenticate with her Benchling account.

**Comparing across sources.** Her first request is a cross-source comparison of IC50 values (a measure of inhibitory potency) with published work on AAV (adeno-associated virus):

> Compare the IC50 results from my last two Benchling experiments with recent PubMed articles on AAV stability.

By naming PubMed, she takes up the option of pulling in public literature, so internal and external knowledge arrive together. On the Benchling side, the integration brings the different data types into one unified answer, which spares her from assembling the picture manually across entries or projects.

**Summarizing insights.** Her team lead then asks how the group's work is going. Team leads and project managers are another audience for the integration, since they need concise summaries of ongoing work and its alignment with external findings for project planning. An insight summarization prompt serves that purpose:

> Summarize the key findings from Benchling experiments and highlight how they align with external literature trends.

The first prompt targets two specific experiments and one measurement, while the second asks for key findings set against trends in the literature.